An old `export` line sits forgotten in the shell profile of a developer who builds a crossword clue generator. She has since moved to AWS access keys in her environment, but her calls to Claude still run with the permissions of the token she tried weeks ago.

The cause is the order in which an SDK client for Claude in Amazon Bedrock picks credentials:

1. Credentials passed when the client is created.
2. The `AWS_BEARER_TOKEN_BEDROCK` environment variable, which holds a bearer token (AWS calls it an Amazon Bedrock API key).
3. The client's AWS credential chain, which includes `AWS_ACCESS_KEY_ID`, `AWS_SECRET_ACCESS_KEY` and `AWS_SESSION_TOKEN`.

Her leftover token sits at step two and so outranks the keys at step three. She can remove `AWS_BEARER_TOKEN_BEDROCK` from her environment, or pass credentials directly at client creation, which take precedence over both.